**`status.healthy: false` as a loop with one step outside it**

`status.healthy` at `false`, as the Claude Admin API reports it for a customer-owned storage bucket, starts a procedure with one single action and two repeating ones. The single action is telling your Anthropic account team at once, one time for each failure, because Sealed Safety Data that doesn't reach the bucket might be lost. The repeating pair is working on the fix and getting the bucket again about a day after `status.last_checked_at`. Each time the field still reads `false`, run the pair again. The trigger is often `external_storage.failed` from Claude API organization webhooks (beta).